Hana operates a Claude Code self-hosted runner with the `--nested-model-access` option, and her organization uses server-managed settings. A test script launches an older, pinned copy of Claude Code from inside a session, and on version 2.1.347 that inner copy was refused.

Version 2.1.347 (December 14, 2026) made this breaking change: in sessions with `--nested-model-access` and server-managed settings, an older Claude Code started inside one is refused. On that version, Hana could update the inner copy or turn the option off.

The behavior changed again a day later. Version 2.1.348 (December 15, 2026) made another breaking change so that `--nested-model-access` works as in 2.1.346, with no nested model access under server-managed settings or Anthropic-managed git. On 2.1.348, then, Hana's sessions have no nested model access while server-managed settings apply, so she should check which version the runner is on.